When a Claude Managed Agents session (beta) terminates, a client that follows dynamic workflow runs stops reading its event stream, whether or not its set of open run IDs is empty. This is the loop's second way out, alongside an `end_turn` idle with no run open. The event that triggers it is `session.status_terminated`. In TypeScript, where `loop` labels the `for await` over the stream:

```typescript
case "session.status_terminated":
  break loop;
```